# Quick Reference: Reviewing Connectors and Tool Permissions in Claude

Claude uses Custom Connectors to reach remote Model Context Protocol (MCP) servers, the internet-hosted servers that supply it with tools, prompts and resources. Managing them happens in Claude's settings, which open differently depending on where Claude is running.

| Where Claude runs | Keyboard shortcut | Mouse route |
|---|---|---|
| Claude Desktop | `Ctrl+Comma` | Top-left menu icon, hover over "File", select "Settings" |
| Browser | `⌘⇧,` (macOS) | Profile icon, then "Settings" |

The browser shortcut is given for macOS. The profile icon route also leads to the settings page.

**Seeing what is connected.** On the settings page, the sidebar has an entry named "Connectors". Selecting it shows every connector currently configured, together with the options for adding new ones.

**Limiting what Claude can do.** One remote server often exposes many tools, and they vary in what they are capable of. To decide which ones Claude may use, click the connected server in the Connectors list. From there you can:

- enable or disable specific tools,
- set usage limits,
- configure other security parameters to fit your needs.

These permissions ensure that Claude carries out only actions you have explicitly authorized. A person who has just connected a code repository server, for instance, can open that server's entry, read through its tools and disable the ones Claude should not use.

**Keeping the list in order.** Several remote MCP servers can be connected at once. Organize connectors by purpose or project, review them regularly, and remove those that are no longer in use.